**Compliance API: unified Claude chats and Word downloads**

The Compliance API was extended twice on October 8, 2026, both times in beta. Its chat endpoints began to return chats from the unified Claude experience in addition to what they already returned. That extension was for Claude Enterprise organizations and worked with an existing Compliance Access Key. Separately, the API became able to download Claude Docs documents, delivering them as Word files.